Kenji writes plain JavaScript and has no wish to set up a compiler. He wants to offer Claude a tool, sees "TypeScript" in the library's name, and assumes it isn't for him.

The MCP TypeScript SDK also works from plain JavaScript. Anthropic's quickstart "Build your first MCP server for Claude" uses it that way to build an MCP server, a program that gives Claude tools to call. The project has two dependencies: the SDK and `zod`, which the SDK uses to describe tool inputs. From the project folder, Kenji installs both and checks the result:

```bash
npm install @modelcontextprotocol/sdk zod
npm ls --depth=0
```

The second command lists the two packages with their versions. The quickstart was verified with `@modelcontextprotocol/sdk@1.30.1` and `zod@4.6.5`, so those are the numbers to compare his output against.